Graham runs developer tooling at a game studio on an Enterprise plan. He installed the studio's plugin on engineers' machines through Claude Code managed settings, using `extraKnownMarketplaces` to register the marketplace and `enabledPlugins` to install the plugin. After each push, he posts in the team channel asking whether anyone has the new version, and the answers are mostly no.

The setting to check is auto-update for that marketplace. A marketplace is the Git repository that lists the plugin, and on the managed settings route Claude Code refreshes it and updates the plugins installed from it when auto-update is on for that marketplace. Graham turns it on for his fleet. The same holds on Team plans.

He also checks `plugin.json`. If it sets `version`, that value has to rise with every release for Claude Code to see an update.